**Organization sync and the default branch**

Organization sync is the process that brings an organization's own plugins from a Git repository to members' claude.ai accounts when the plugins are rolled out through organization settings, on a Team or Enterprise plan. It reads the repository's default branch. Members receive a new version only after the marketplace, meaning the repository as added in organization settings, has synced. A change that exists only on another branch therefore doesn't reach members.